The manual setup form, opened with **Add manually** when connecting GitHub Enterprise Server (GHES) to Claude Code on a Team or Enterprise plan, collects the connection details for a GitHub App that the administrator created on the GHES instance. It asks for a display name and the GHES hostname, with an optional port. It also asks for five values from the app: its ID, client ID, client secret, webhook secret and private key. Two further fields are optional, namely a custom CA certificate and read replica hostnames.